Customers of a knitting-pattern converter now see a new homepage address, although Anthropic turned that edit down on Thursday. A yarn shop that wants to sign up is refused, and the owner assumed that rejection would restore the old setup and reopen sign-ups.

The converter is a Linked billing app under Claude Platform OAuth, which is in beta and lets customers link their organizations so the app bills Claude usage to them. A rejected change to a live app stays in effect, and the status becomes **Not approved**. The rules from the review period carry on: only people on the **Test users** list can make new connections, and anyone linking must set a monthly spend cap of $50 USD or less. Customers who already linked stay linked. Further edits start no review, so the owner has to contact Anthropic support to request one.